The Claude Console path and the Admin API path both set up a Google Cloud Storage bucket as customer-owned storage for Enterprise Frontier Safeguards (EFS, beta). With the Console, you create the bucket using Terraform and then connect it there. With the Admin API, you register the bucket, create it from a Terraform file that the Claude Console provides, and activate it through the API. Either way, setup has three parts: checking your Google Cloud organization policies, creating and testing the bucket, and using it in a workspace.